Answer quality or latency that looks worse after a switch to adaptive thinking may tempt a developer to revert, and the model version decides whether that is possible in the Claude API. On Claude Sonnet 4.6 or Claude Opus 4.6, the deprecated extended thinking mode still runs, so reverting between turns succeeds. On a Claude 4.7 or later model the attempt fails, because `thinking.type` `"enabled"` is refused, which rules out restoring `budget_tokens` as a fix.